**Which header lets the Claude API choose a fallback model**

To have the Claude API retry a refused request on the model Anthropic recommends for that kind of refusal, a developer must include the `server-side-fallback-2026-07-01` header. Anthropic stated this requirement on July 24, 2026, at which point server-side fallback was a beta feature. The header is what the `"default"` mode of the `fallbacks` parameter requires, so it accompanies any request that sets `fallbacks` to `"default"`.